The Lusha plugin for Claude, which finds and enriches B2B contacts and companies, is set up with one sign-in. It does not require an API key. Lusha's Claude marketplace listing also says the plugin works with every Lusha plan, and it names the Free plan explicitly as one of those included.